**Q: One Claude Code self-hosted runner exits with `cannot create or write to base directory`. Another says the base directory check timed out. Both are permissions problems, right?**

Only the first points that way. The message `cannot create or write to base directory` means the runner can't create or write to the path set by `--base-dir`, which defaults to `/workspace`. Fix the ownership of that directory, or point `--base-dir` at a writable path.

A `[runner:fatal]` line saying that the base directory check timed out has a different cause: the directory sits on a hung NFS or CSI mount. For that runner, check the health of the mount instead of its permissions. The startup check exists on v2.1.225 and later of the runner for self-hosted environments (public beta, Team and Enterprise plans).